The Compliance API and the Analytics API are two of the visibility and logging features in Anthropic's Claude Enterprise, and they supply different kinds of data. Through the Compliance API, an organization gets programmatic access to activity logs, chats, files, and projects. The Analytics API provides aggregated adoption and engagement data. Audit logs and OpenTelemetry sit beside them in the same feature group.